For decisions about information architecture, Anthropic's Design plugin points to a study that involves 15-30 participants and lasts 1 week. The method with those figures is card sorting, as set out in the plugin's user-research skill. Of the six methods that skill lists, this is the only one given a single time value rather than a range of weeks.